Organizations that export OpenTelemetry data from Claude Desktop can supply resource attributes through managed configuration. The attributes are given as an object, and the option first appeared on 2026-04-29 in v1.5354.0. In JSON configuration (a local file or bootstrap remote), the path is `otlp.resourceAttributes`. When the setting is pushed by MDM as a plist or registry entry, its key is `otlpResourceAttributes`.